Programmatic tool calling on the Claude API is written in C# against the non-beta message path, `client.Messages.*`, where `client` is an `AnthropicClient`. Code for this feature in the Anthropic C# SDK works with `ToolResultBlockParam` and `ContentBlockParam`. It also needs a code execution tool definition, and the dated class that goes with this feature is `CodeExecutionTool20260120`.